An automation in a language-learning product locks a school's account the moment Anthropic flags it in any way. One school was locked out even though the limit was due to end on a set date. The product uses the Claude API with a user profile per school, and that profile's `enforcement_status` read `restricted`, meaning at least one enforcement action was open and none was a ban.

Locking the account wasn't required here. When a restriction on a user profile has an end date, the platform doesn't need to stop serving the end customer. A restriction of that kind might cover only some models.

The end date appears in the `expires_at` field of the entry in `enforcement_actions`. It holds the time the action ends by itself, or `null` when there is no end date. The automation can read this field before deciding what to do with the account.